Seconds are a noisy measure on the Claude API, while the number of bytes in each request is far steadier. A developer judging whether to keep a message thread should record both: bytes per call, and time to first token (TTFT) for the second call onward. Continue calls that failed and calls that were retried belong in the TTFT numbers, because they are part of what a threaded conversation actually costs in waiting time.